**The Zoom Scribe quickstart wants Node 24 or newer. I take it our own service has to declare the same minimum?**

Not necessarily. Zoom's official `scribe-quickstart` sample does assume Node `>=24`, but the Samples Validation reference in the Scribe skill of the Zoom plugin for Claude calls that constraint stricter than many deployment environments actually need. Its advice is to verify your runtime before copying the constraint unchanged. The reference does not name a lower version that is known to work, so the minimum for your service is something to establish by checking your own environment.